`anthropic::Client` is the object through which Anthropic's beta Rust SDK calls the Claude API. It has a constructor without arguments, `Client::from_env()?`, and one that accepts an explicit API key, `Client::new(key)`. Whichever you choose, construct the client a single time and clone it wherever another part of the program needs one.

```rust
use anthropic::Client;

let client = Client::from_env()?;
let for_worker = client.clone();
```